Grace maintains three internal apps that each connect Claude to the same ticketing data. She has copied the glue code into all three, and every fix has to be made three times. She would like to build the pieces as modules and learn both sides of the connection.

The Model Context Protocol (MCP) is the topic she should study. The Claude Academy course "Claude with Amazon Bedrock" presents MCP as the protocol for building modular AI applications and gives it a 12-lesson module called "Model Context Protocol". In it, Grace would define custom tools and resources, implement MCP servers and clients, and handle the full integration lifecycle. The course outcomes also include implementing MCP to define tools, resources, and prompts in client applications.